**Q: We're migrating from hand-rolled HTTP requests to the Anthropic Python SDK. Does the way we link Claude API spans to our OpenTelemetry traces change?**

Yes, the method depends on the client. With raw HTTP, or any client other than the Anthropic SDK, you inject the active span's trace context into the request headers, which adds a `traceparent` header:

```python
from opentelemetry.trace.propagation.tracecontext import TraceContextTextMapPropagator

TraceContextTextMapPropagator().inject(headers)
```

Once a call goes through the Anthropic SDK, the technique is to make it from within one of your own spans, for instance inside `with tracer.start_as_current_span("summarize_issues"):`, where `tracer = trace.get_tracer("my-service")`. Your span then holds the SDK span, and the SDK span holds the API span. During the migration, use header injection for the remaining raw requests and span wrapping for the converted ones.